**So Orange just publishes whatever Claude translates, and human translators aren't really needed anymore, right?**

No. Anthropic's case study of the manga startup Orange reports a 50-75% adoption rate for Claude-generated translations, so a substantial share is not adopted as Claude wrote it. The case study also says Orange has successfully translated difficult elements with Claude, including onomatopoeia (words that imitate sounds) and specialized expressions. The effect on the translators, as Anthropic describes it, is that they can concentrate on the creative and nuanced parts of localization. Human translators remain part of Orange's workflow, with their attention shifted toward those judgment-heavy aspects.